Suppose a developer building an interactive UI with MCP Apps, an extension of the Model Context Protocol (MCP), hits a problem in the extension or thinks of a way to make it better. The route for either case is a GitHub issue. It belongs in the repository that also holds the MCP Apps source code and examples, `modelcontextprotocol/ext-apps`, whose issues page is https://github.com/modelcontextprotocol/ext-apps/issues.